**Q: I recall all the Claude 3 generation models being deprecated in one announcement in January 2025. Was Claude Opus 3 in that batch?**

It wasn't. The January 21, 2025 deprecation announcement covered Claude 2, Claude 2.1 and Claude Sonnet 3. Anthropic announced the deprecation of Claude Opus 3 separately, on June 30, 2025.

A second date is easy to confuse with it. On July 21, 2025, Anthropic retired Claude 2.0, Claude 2.1 and Claude Sonnet 3, after which requests to those models returned an error. Claude Opus 3 was not named in that retirement, and June 30, 2025 marks its deprecation announcement.